**Matching ID prefixes to usage filters**

A `sesn_...` ID identifies a Claude Managed Agents session and goes in `session_ids[]` on `GET /v1/organizations/analytics/usage`, the beta Claude API endpoint for token usage by dimension. A `uprof_...` user profile ID belongs in `user_profile_ids[]`, and a `wrkspc_...` workspace ID belongs in `workspace_ids[]`. Usage that originated in particular Slack channels is selected with `slack_channel_ids[]`. No list may exceed 100 entries. To see values for each item, set `group_by[]` to `session_id`, `user_profile_id`, `workspace_id` or `slack_channel_id`.

```
GET /v1/organizations/analytics/usage?starting_at=2026-04-01T00:00:00Z&session_ids[]=sesn_...&group_by[]=session_id
```